How gateways and proxies behave when they carry Model Context Protocol (MCP) traffic is a subject that two community groups cover. Technical gateway specifications are the focus of the Gateways Interest Group. Context about how enterprises deploy MCP in such setups comes from the MCP Enterprise Interest Group, whose charter describes the relationship as a direct overlap.